**Q: Claude Code bills per token. What am I really paying for?**

You are paying for inference, according to Lydia Hallie's August 14, 2026 article "Maximizing the value of your Claude Code sessions." Inference there means the time it takes a GPU, a TPU, or whatever hardware the model happens to be running on to run the model over your tokens. She lists three things that decide how much of that time a token takes. The first is which model you're running. The second is whether it's an input token going in or an output token coming out. The third is whether the token was cached.